**Q: I'm new to Claude Tag. Is there a special form or dashboard for sending it a GitHub task, and where do I look for the answer?**

You send the request as an ordinary Slack message that mentions `@Claude`, pasted into the channel or thread where the question came up. For example:

```text
@Claude in acme/data-pipeline, how does the export retry logic decide when to give up? Name the files involved.
```

Claude clones the repository into an isolated workspace and works there. Progress updates appear in the same Slack thread, and so does the final result, so the people who were discussing the question can read the answer where they asked it. The repository has to be one an admin granted for that channel.